**`bucket_width` and its replacement**

`bucket_width` chose the time bucket size in Claude's legacy Usage and Cost API and defaulted to `1d`. The beta Usage and Cost Analytics API renames it `time_bucket_width` and gives it no default. Send `time_bucket_width=1d` to keep getting daily rows, or leave the parameter out to receive totals for the whole range. The Analytics cost endpoint also accepts `1m` and `1h` buckets and every filter. Setting a bucket width makes `ending_at` required.